**Q: Claude Code won't publish my artifact. What about the file itself can cause that?**

Check the file's content and its location. Claude Code publishes an artifact, its live page on claude.ai, as HTML. Publishing fails if the page doesn't decode as text, and it also fails if the page contains the Unicode replacement character `U+FFFD`, so search the file for that character and remove it.

Location is a separate check. A file at a path that names a network host is refused without being read, regardless of what it contains. Windows has an exception for mapped drives. If your file sits on a network share and is refused, work from a local copy whose path doesn't name a network host.